To stop an agent from looking up the answer during an eval built on past cases, a team should conceal how each case was resolved and everything recorded afterward. The examples themselves are made by labeling historical data and transforming it to fit schemas defined in advance, work that subject matter experts often contribute to. Anthropic gives this guidance in its December 14, 2026 article "Don't let infrastructure slow down your agent build."